**Q: What's the ZDR status of Claude prompt caching? Any fine print?**

Prompt caching is eligible for zero data retention (ZDR), with two points to note. First, restrictions apply to Covered Models, so eligibility is not unconditional for those. Second, "not stored" refers to your prompts and Claude's outputs. To make caching work, KV cache representations and cryptographic hashes are held in memory for the length of the cache TTL, the entry's lifetime, which is 5 minutes by default or 1 hour if you choose the longer duration. Once that TTL expires, they are promptly deleted.